After a busy season, a wedding caterer has months of NotePlan notes scattered in the wrong places, half-finished to-do items, and labels applied inconsistently. He wants help that can both change the content and tidy where it lives.

Noteplan, an MCP server in the Claude marketplace that gives tools for working with the NotePlan app on macOS, is described as doing both jobs. Its listing says: "Read, create, and edit notes and tasks in NotePlan." It also says: "Organize folders, spaces, and tags." By that account, the server can read an old menu note, create a new one for an upcoming event, and edit his tasks, and it can also organize the folders, spaces and tags around them. Among the tools that the listing names are `noteplan_get_notes`, `noteplan_manage_note`, `noteplan_edit_content` and `noteplan_folders`. He adds the plugin through the "Add to Claude" link on its marketplace page.